**Is risk detection limited to the Claude API?**

*We run self-hosted Claude Managed Agents against Amazon Bedrock today and might move clouds later. Will it carry over?*

Four inference providers work with it: the Claude API, Amazon Bedrock, Claude Models on Google Cloud (Google managed), and Microsoft Foundry. Bedrock is therefore supported now, and two of your possible destinations have an extra step.

On Google Cloud, edit the organization policy `constraints/vertexai.allowedPartnerModelFeatures` to allow this value:

```
publishers/anthropic/models/claude-haiku-5-5:structured_outputs
```

On Microsoft Foundry, compare your deployment's name with the model ID. If the two differ, map the model ID.

Avoid `gateway` as the value of `inference.provider` if you want risk detection, because every check fails immediately with it.